Priya runs engineering for a team that maintains a Model Context Protocol (MCP) server. Every quarter she guesses when the next specification version will land, and her staffing plan keeps sliding as a result.

MCP SEP-3398, "Release Cycle Updates", gives her fixed points to plan around. It is a Process proposal created 2026-09-17 and accepted 2026-10-14. It sets a specification release every six months, generally on the last Tuesday of March and September, so that implementers have a regular planning horizon.

Each release has its own eight-month cycle, and successive cycles overlap by two months. During the overlap, one release finishes stabilization while roadmap priorities for the next are prepared. Priya can budget for two specification releases a year, and she should take each exact date from the calendar that the release managers publish for that cycle.